**Five mistaken beliefs about customer-managed encryption keys**

**"Anthropic generates a dedicated key for us."**
It works the other way around. With customer-managed encryption keys (CMEK), you create the key in your own AWS KMS, Google Cloud KMS, or Azure Key Vault. Anthropic then uses it to encrypt certain data at rest that Claude stores. The word "certain" matters, since the key does not cover everything.

**"It's a mandatory step that any organization must complete."**
CMEK is an optional feature. An eligible organization that wants it turns it on by getting in touch with its Anthropic account team.

**"Protection reaches back to cover our history."**
Only data written after the key takes effect is protected by it. A workspace that has been in use for a year does not gain your key's protection for that year's data by having a key attached today.

**"A workspace can have a key and keep nothing."**
On Claude Platform, a workspace with a key must retain data. Anyone who assumed that a keyed workspace could operate without retention needs to revisit that plan before a key is attached.

**"Attaching a key affects encryption and nothing else."**
The attachment can also turn on Access Transparency, another Anthropic feature, and the scope can be either your whole organization or a single workspace. Find out which scope would apply to you beforehand, so that colleagues outside the encryption project aren't surprised by a change that reaches them.